With an afternoon free, an open-source maintainer wants pull-request summaries arriving in Slack and needs to know what to do first. The Daily brief quickstart in anthropics/claude-quickstarts, a scheduled deployment on Claude Managed Agents, gives a setup sequence to be followed in order:

1. Create the Slack app through the README's one-click link and get its bot token.
2. Get a read-only GitHub token.
3. Fill in `.env`.
4. Run `agents/setup.sh`, which adds the credentials to the vault and pauses the deployment on creation.
5. Write `preferences.md` and run `scripts/seed-preferences.sh`.
6. Run `scripts/run.sh` to check a run without waiting for the schedule.
7. Unpause the deployment.

Unpausing comes last because the deployment should stay paused while testing, and manual runs work in that state. He needs `ant` 2.0 or later and `jq` before beginning.